**Where do I start with tracing Claude requests?**

*Hi all, I'm new to observability and have never touched OpenTelemetry. My app calls Claude through the Anthropic SDK, installed a while back. What comes first?*

Start with packages. Install the latest version of the Anthropic SDK for your language, or upgrade the copy that you already have. Because your application doesn't use the OpenTelemetry SDK yet, install that as well, together with a console exporter. An exporter is the component that sends spans, the records of traced operations, to a destination, and the console exporter prints them so that you can see them. An application that already uses the OpenTelemetry SDK only needs the Anthropic SDK install or upgrade at this stage. The next step is registering a tracer provider, the object that creates spans and passes them to the exporter.